Listings written by a Claude-powered real estate copy tool started out with a simple yes-or-no check. Now a judge model also rates each one and explains its rating, and the developer has been cramming score and reasoning into a single string.

Rows in `results.jsonl`, the per-case results file of the `/claude-api hillclimb` eval loop, keep the two apart. `grade` accepts a bool, a number, or a `{metric_id: number}` dict, so the original yes-or-no check was already valid and several scores fit in the dict form. The judge's reasoning goes in `explanation`, an optional sibling of `grade` shaped as `{metric_id: "judge reasoning"}` and meant for judge-kind metrics.

```json
{ "grade": {"pass": 1, "quality": 7.2, "verbosity": 3.0},
  "explanation": {"quality": "Cites two sources; balanced."} }
```

In this row fragment, `quality` is the judge-kind metric, so it is the one with an explanation. The values inside the `grade` dict stay numeric.